**"Test the edges" in the MCP Inspector workflow**

"Test the edges" is the third step of the MCP Inspector's recommended development loop for a Model Context Protocol (MCP) server. It follows exploration in the web client and precedes writing a CI assertion with the CLI. The step names three kinds of edge case that apply to a server under test:

- invalid inputs
- missing required prompt arguments
- concurrent calls

HTTP servers have one more item to cover, which is running under both protocol eras, `legacy` and `modern`.